Lena runs a one-person business selling a scheduling tool for dog groomers. She interviews customers, sketches screens and releases updates herself, so no single job title describes her. She wonders whether an AI course for "builders" means someone like her.

It does. Claude Academy's "AI Fluency for builders" course is addressed to product people, designers and makers, and it describes builders as owning the full arc from customer problem to shipped solution. Lena's work, from hearing a groomer's complaint to releasing the fix, matches that arc. The first lesson's exercise reflects the same idea of ownership. It asks her to name the product, the users and the problem it solves, and then to write down her role and what she is personally responsible for shipping. She can begin with that lesson, "Welcome to AI Fluency for builders", which takes 15 minutes.